Getting cache hits on the Claude API depends on a prefix that stays byte-stable across requests, and dynamic content sitting above a breakpoint breaks the cache. Good placement therefore starts from that prefix-match invariant, then sorts the inputs by stability, picks an established breakpoint pattern and checks the result against known anti-patterns. Only after that work are the prompt caching breakpoints written into the request as `cache_control` markers, which should never be scattered by guesswork.